Five risks at most, ranked so that the largest dollar impact leads: that is the limit on warnings in a forecast built by Anthropic's small-business plugin. A risk qualifies when it would turn the low end of the cash estimate negative or cause a liquidity crunch, and Claude writes it up in a single line. This rule belongs to the risk-flagging step of cash-flow-snapshot, the plugin's 30/60/90-day forecasting skill, published in the knowledge-work-plugins GitHub repository.